Before wiring Claude into a poetry-workshop site, a Ruby developer wants a tiny test request to confirm that replies can arrive piece by piece. He is unsure how to write the model name and which arguments to pass.

The Anthropic Ruby SDK's streaming example for the Claude API works as that test. It goes through `client.messages.stream` with three arguments:

```ruby
stream = client.messages.stream(
  model: :"claude-opus-5-6",
  max_tokens: 64000,
  messages: [{ role: "user", content: "Write a haiku" }]
)

stream.text.each { |text| print(text) }
```

The model is given as the Ruby symbol `:"claude-opus-5-6"`, `max_tokens:` is set to `64000`, and `messages:` holds one hash with the role `"user"` and the content `"Write a haiku"`. The final line prints the haiku's text pieces. The same arguments sent to `client.messages.create` with `stream: true` would raise `ArgumentError`.